A contractor leaves a project on Friday, and their Google Cloud access is revoked that afternoon. On Monday, the long agent session they started is still active, and the weekly deployment they created has launched a new run. This is the expected result for Claude Managed Agents (beta) on Claude Models on Google Cloud (Anthropic managed), where revocation halts neither running sessions nor scheduled deployments. Ending that work takes the Managed Agents stop procedure: interrupt the session, pause or archive the deployment, and complete the remaining steps.